Claude Managed Agents for Amazon Bedrock, announced by Anthropic in public preview, is operated by AWS. Four kinds of data stay within AWS: prompts, outputs, agent memory and session history. The tools that agents use, and the environment in which they run code, stay in the customer's own AWS account.